**Validation says `invalid`. We put every failure on an exponential backoff queue, so this one clears up eventually, right?**

Backoff is the wrong response to that status. When `mcp_oauth_validate` in Claude Managed Agents (beta) returns `status: "invalid"` for an `mcp_oauth` vault credential, one of two things happened: the grant is gone, or the OAuth server rejected the refresh with a 4xx. The action to take is to prompt the end user to re-authorize.

Take these credentials off the retry queue and send the user through your authorization flow. Waiting and retrying belongs to a different status, `unknown`, which marks transient errors: a 5xx, a 429 or a network failure. A 429 therefore lands under `unknown`, even though its code is in the 400 range.